A technical lead at a property management firm is sketching on a whiteboard how tenants will join a Zoom meeting inside the residents' web app. Before assigning tickets, she wants the order of calls between browser and server.

The Zoom plugin's "Custom Meeting UI (Web)" guide, in anthropics/knowledge-work-plugins, gives a minimal architecture for Meeting SDK Component View, the option that renders a meeting within a page:

```text
Browser UI
  -> fetch signature from backend
  -> ZoomMtgEmbedded.createClient()
  -> client.init({ zoomAppRoot })
  -> client.join({ signature, sdkKey, meetingNumber, userName, password })
```

First the browser asks the backend for a signature, a value the backend generates and the join call requires. Then it creates the client, initializes it with `zoomAppRoot` (the page element that holds the meeting), and finally joins with the signature, `sdkKey`, meeting number, user name and password.